`order=desc` flips a Claude Compliance API local session transcript so that the newest messages come first; without it, the oldest come first. It applies to the messages endpoint through which Claude Enterprise organizations read sessions that ran on users' machines. Page cursors are tied to the sort order in force when they were issued. A `next_page` value from an oldest-first walk is therefore rejected with a 400 if sent together with `order=desc`.